Dmitri runs tooling for a Java team and has added his company's own plugin marketplace, which lists a Java language server plugin. One colleague was offered Anthropic's plugin instead, and another colleague was never offered anything.

Both outcomes follow from the rules of Claude Code's **LSP plugin recommendation** dialog, which suggests code intelligence plugins (plugins that connect Claude Code to a language server). The dialog needs two things. A marketplace the user added, or the official one Claude Code registered, must list such a plugin for the edited file's extension. The plugin's binary must also be installed.

When several marketplaces cover the same extension, the official marketplace's plugin is the one offered, so the first colleague saw `jdtls-lsp`. The second should check whether the plugin's binary, `jdtls` for `jdtls-lsp`, is installed and on the `PATH`.